The `iss` and `iat` claims are required by Anthropic's Workload Identity Federation on any JWT-SVID (a SPIFFE workload identity as a signed JSON Web Token) used to authenticate to the Claude API. Neither claim is mandated by the JWT-SVID spec, so your SPIFFE implementation has to be configured to populate both. SPIRE sets `iat` automatically and takes `iss` from the `jwt_issuer` server setting, as in this `server.conf` excerpt:

```text
server {
    trust_domain         = "prod.example.com"
    jwt_issuer           = "https://oidc-discovery.prod.example.com"
    # ...
}
```